# Reply to a Colleague Who Asked Whether to Request Claude Mythos 5.1

Hi Dana,

You asked whether Claude Mythos 5.1 is a bigger or pricier model than the Claude Fable 5.1 we already use. It is neither. Claude Mythos 5.1 offers the same capabilities as Claude Fable 5.1 and shares its specifications and pricing. The difference is who may use it: only organizations verified through one of Anthropic's verification programs, the Cyber Verification Program being one example. There are two ways to ask for access. An organization can apply to the program that covers its use case, or it can contact its Anthropic, AWS or Google Cloud account team.

Because the specifications are shared, what you know about Claude Fable 5.1 describes Mythos 5.1 as well. Fable 5.1 reads text and images and writes only text. June 2026 is both its training data cutoff and its reliable knowledge cutoff, meaning the point up to which its knowledge is most extensive and reliable. Requesting Mythos 5.1 would not get us later knowledge.

There is a different question that deserves our time. Claude Fable 5.1 is now a legacy model, and Claude Fable 5.2 is the current Fable model. Fable 5.1 is still available, but Anthropic suggests considering a migration. Per million tokens, Fable 5.2 charges $8 for input and $40 for output, while Fable 5.1 charges $10 and $50, so both base prices are 20% lower on the newer model.

We are not under immediate pressure. Claude Fable 5.1 was released on September 1, 2026, its status is "Active (legacy)", and it will retire not sooner than September 1, 2027. I suggest we trial Claude Fable 5.2 on our evaluation set next.

Best,
Ilan